**Q: Meko datapack tools: what are the exact names?**

Meko, a data-persistence plugin in the Claude marketplace for teams of AI agents and humans, lists five tools with the `datapack_` prefix:

- `datapack_create`
- `datapack_describe`
- `datapack_list`
- `datapack_update`
- `datapack_delete`

One naming difference is easy to miss. Meko's conversation tools include `conversation_get`, but the datapack group has no tool with "get" in its name and includes `datapack_describe`. These five sit among the 23 tools that the Meko plugin lists in total.